**Q: I thought MCP tool descriptions found through tool search got chopped at 2,048 characters, and that WebSocket servers had no message size limit. Correct?**

Neither holds after Claude Code 2.1.295. MCP tool descriptions that the model loads through tool search used to be cut at 2,048 characters; that release raised the cutoff to 16,384. WebSocket (`ws`) MCP servers picked up a size limit in the same version: a message larger than 16 MiB is no longer parsed, and it closes the connection. The other MCP transports already had that 16 MiB limit, so the change brought `ws` in line with them. If your WebSocket server sends very large messages, keep each one within 16 MiB.